`external_storage.failed` and `external_storage.recovered` are event types of organization webhooks, a Claude Platform feature in beta. Anthropic runs a daily check on buckets used as customer-owned storage. A bucket that fails the check triggers `external_storage.failed`, and the same bucket passing again triggers `external_storage.recovered`. Both event types were added on November 23, 2026.